A startup runs a bot that fixes failing builds. Its lead crossed Claude Opus 5.5 off the shortlist on sight, because every one of its token prices, cache reads included, is twice that of Claude Sonnet 5.5.

Doubling the token price doesn't necessarily double the bill. A more capable model can finish a task with less work, which offsets much of the premium. Anthropic measured this on its SWE-bench Pro subset, a coding benchmark whose scores aren't comparable to the public leaderboard. With effort (the setting that trades cost against intelligence) at `low`, Claude Opus 5.5 solved 87.4% of tasks at $0.12 per solved task. Claude Sonnet 5.5 at its default `high` solved 87.6% at $0.11. The pass rates match inside run-to-run noise, and the cost gap is about 7%.

The lead should put Opus 5.5 at `low` back in and price both per fixed build.